A beekeeping logbook app crashed overnight and lost yesterday's chat about a swarming hive. Its developer had switched to sending Claude only each new question and now hopes that the old conversation survives somewhere on Anthropic's side.

It doesn't. The app uses message threads, a beta feature of the Messages API (header `message-threads-2026-08-12`) that keeps a conversation on the server briefly. The API chooses each thread's expiry, but it always deletes the contents, meaning the conversation, system prompt and tools, no more than 1 hour after the thread's last use. While the thread lives, those contents stay in memory, encrypted under a server-managed key, and are never written to durable storage. Even so, message threads are not eligible for zero data retention (ZDR). Hive notes that must last belong in the app's own storage.